The `bump-plugin-shas` action in `anthropics/claude-plugins-community` clones external marketplace plugins at their new commit in order to validate them, and it follows two rules when building those shell commands. All interpolations are quoted, with `--` markers. The path that a plugin is cloned into is derived from the entry's index and is never derived from the plugin's name.